A scooter insurer's Python chatbot uses one enormous prompt string, and every edit sends the developer hunting through it for the relevant lines.

For a Claude customer support agent, break a complex prompt into subsections and write one task's part at a time. Debugging gets easier because each part can be adjusted quickly by itself. Anthropic's example stores each part as a string constant in `config.py`, starting with the greeting and general guidance task. `STATIC_GREETINGS_AND_GENERAL` wraps company background, products, hours and the phone number in `<static_context>` tags. This excerpt omits the background paragraphs:

```python
STATIC_GREETINGS_AND_GENERAL = """
<static_context>
Acme Auto Insurance: Your Trusted Companion on the Road

Acme Insurance offers the following products:
- Car insurance
- Electric car insurance
- Two-wheeler insurance

Business hours: Monday-Friday, 9 AM - 5 PM EST
Customer service number: 1-800-123-4567
</static_context>
"""
```

Product details get their own constants, such as `STATIC_CAR_INSURANCE`.